**I'm writing a parser before I have Admin API access. What comes back when you retrieve a single API key from Anthropic?**

The Admin API's Retrieve API Key endpoint, `GET /v1/organizations/api_keys/{api_key_id}`, returns an `APIKey` object. The example 200 response has eleven top-level fields: `id`, `created_at`, `created_by`, `expires_at`, `key_type`, `name`, `partial_key_hint`, `principal`, `scope`, `status` and `type`.

In that example, `created_by`, `principal` and `scope` are nested objects, and the other eight fields are strings. None of them carries the key's secret value, which this endpoint never returns; `partial_key_hint` holds only a fragment such as `sk-ant-api03-R2D...igAA`. To test against real data later, you will need an Admin API key.